Three attempts is the most that a failing Claude API request gets from Ruby under default settings: the first try and up to two more. Only certain errors trigger the repeats. On the HTTP side these are 5xx server errors, 429 Too Many Requests, 409 Conflict and 408 Request Timeout, while timeouts and connection errors qualify as well. This is the retry feature built into the Anthropic Ruby SDK.